**Q: We don't have Autodesk Fusion connected, so I take it rfq-to-quote can't finish a quote for us?**

It can. In the Claude for Manufacturing plugin, the rfq-to-quote chain still completes without Fusion. Step 7, the design step, offers a hand-entered feature list, prefilled from the drawing as read, with every row cited and marked `origin: hand_entered`. The estimator confirms it at Gate 3, the design confirmation. Without that list, step 7 is skipped, and after Gate 3 the hours ladder (routing, recorded actuals, geometry-derived, first principles) starts at whatever rung exists, down to first principles, labelled. The internal sheet says "Fusion not connected — no model built".